**Q: Checking my reading of `integrate_datasets`: with cell type labels it still trains scVI first and builds scANVI from it?**

That reading is correct, provided `labels_key` is given and is a column of `adata.obs`. In this pipeline function from the scvi-tools skill of Anthropic's bio-research plugin, the unsupervised scVI model is trained for up to 200 epochs. The label-using scANVI model is then initialized from it, trained for up to 50 epochs, and its embedding is stored as `X_scANVI`. Otherwise only scVI is trained, for up to 200 epochs, and the embedding is stored as `X_scVI`.

```python
scvi_model.train(max_epochs=200)

model = scvi.model.SCANVI.from_scvi_model(
    scvi_model,
    labels_key=labels_key,
    unlabeled_category="Unknown"
)
model.train(max_epochs=50)
rep_key = "X_scANVI"
```